A new hire on a tools team has to wire up the filtering proxy for an automated assistant, and he wants one representative start-up line to work from. He has also been told that cookies from remote sites shouldn't reach the assistant.

The documentation for `srt-proxy`, the standalone HTTP proxy in Anthropic's Sandbox Runtime (srt), shows what a typical host program runs:

```sh
# fd 3: lifeline, fd 4: listening socket, fd 5: decider socket, fd 6: CA pipe
srt-proxy --lifeline-fd 3 --listen-fd 4 --decider-fd 5 --ca-fd 6 \
  --strip-response-header set-cookie set-cookie2
```

Descriptor 3 is the lifeline, a pipe whose end shuts the proxy down. Descriptor 4 is the listening socket, 5 is the socket to the decider (the process that allows each request), and 6 is the pipe carrying the TLS-termination CA. `--strip-response-header <names...>` lists response headers that are never passed back to the client, here the two cookie headers.